Cainex's improvement loop for medical coding begins with an agent processing a batch, co-founder and CTO Uriah Israel said in Anthropic's "The Claude Code guide for startups" (August 20, 2026). Auditors review the codes and the model's reasoning in an internal app, with everything versioned and auditable. Claude Code then reads the predictions, corrections and comments from the database, where each correction is tagged by code type, such as diagnosis or procedure. It revises the instruction that produced the mistake, or writes new guidance for a genuinely new case, and each change is tested against the failed records. The enforced rule is "fix the principle, not the example."